A product lead at a software company is planning next quarter's work on an assistant built with Claude. His engineers ask how AI-generated output gets flagged and checked, and he considers having them reverse-engineer the details.

Anthropic has said that it will help here. In line with its commitments under the EU Code of Practice on Transparency of AI-Generated Content, it aims to support builders in meeting their own transparency obligations, and it will share technical guidance on its marking and detection approach as that guidance becomes available. Meanwhile, the free Claude Content Checker verifies Content Credentials (C2PA provenance metadata) in files. Text watermark detection is in private preview for eligible organizations and select enterprises, and interest can be registered through the Claude Watermark Detector Access Request Form. His company should still assess independently what Article 50 of the EU AI Act requires of its product.